"I've run out of things to listen to, and I'm tired of songs," says a long-haul truck driver planning next week's routes. She likes maritime history and would happily follow either a talk show in episodes or a whole book read aloud.

The Spotify plugin for Claude covers spoken audio as well as music. One of the abilities named on its listing in the Claude marketplace is finding podcasts and audiobooks that match a person's interests, which is exactly the gap she has.

Once she has added the plugin with the "Add to Claude" button on its claude.com page, she tells Claude what interests her, for example, "Find podcasts and audiobooks about maritime history." Her stated interest is what the search is matched against, so she does not need to know any titles beforehand.